Back from three weeks of leave, Priyanka, who manages a portfolio at a holding company, wants to know what has moved at the businesses her team keeps an eye on. She has also lost track of which ones are being watched, and she suspects one recurring check is no longer needed.

All three questions fall to the `monitoring` skill in the Grasp plugin for Claude, a marketplace plugin of deal-work workflows. The skill is used for Grasp company monitors, which watch companies, and for monitored values. Its scope covers what is watched, what changed since a date or during a period, summaries of monitor updates, and starting or stopping a recurring monitor. Priyanka can ask what is currently watched, ask what has changed since the date she left, request a summary of the updates, and then have the unneeded recurring monitor stopped.